**Q: About to paste Anthropic TypeScript SDK debug output into a bug report. What's actually in there, and what's missing?**

At the `'debug'` level, the SDK logs HTTP requests and responses, with headers and most bodies. It redacts some authentication-related headers, such as `authorization` and `x-api-key`. Bodies are a different matter: sensitive data in a request or response body might still be visible, so read the output before you share it.

Three kinds of body are left out of the logs:

- File uploads and downloads.
- Streamed responses, apart from an event that the SDK can't parse.
- Error responses that the SDK retries.

So if your bug involves a stream or an error that was retried, the debug output might lack the body you're after.